Choosing between standard speed and fast mode on Microsoft Foundry means choosing a deployment, because the deployment determines speed there in place of the `speed` request parameter. A team moving off Claude Opus 5.5 that still needs fast mode holds on to its existing `claude-opus-5-5-fast` deployment. A team ready to run Claude Opus 5.6 at standard speed sends its requests to a deployment of `claude-opus-5-6`.